If Claude's request to `/v1/data-2` carries a secret meant for `/v1/data`, look at how the credential's prefix ends. In the Claude Tag API (beta, Claude Enterprise organizations only), a prefix written as `/v1/data` takes in any path beginning with those characters. Changing the `path_prefixes` entry to `/v1/data/` confines the match to paths below it, but then `/v1/data` itself stops matching. Either way, limit the secret at the service too, because its permissions aren't replaced by prefixes.